The Verification Portal is where a customer who applies to Anthropic for Enterprise Frontier Safeguards (EFS) accepts the EFS terms. That acceptance, together with Anthropic's approval, turns the `storage`, `cmek` and `human_review_exemption` features on the customer's user profile `active`; approval by itself does not. A platform that retrieves the user profile on Claude Platform might see no sign of a decline, so it asks the customer how the application stands.